# Code review: a shell script that lists notes from a Bedrock memory store

The script under review calls List Memories, an endpoint of the beta Claude API on Amazon Bedrock, to fetch memories stored under `/notes/`. The submitted URL was:

```bash
"https://bedrock.$AWS_REGION.amazonaws.com/anthropic/v1/memory_stores/$MEMORY_STORE_ID/memories?path_prefix=/notes"
```

**Change required: the prefix has no trailing slash.** A `path_prefix` value must end with `/`. Use `/notes/`. Matching works on complete path segments, so the corrected prefix selects `/notes/todo.md` and leaves out `/notes-archive/todo.md`.

**Keep the filter.** Dropping `path_prefix` would list the entire store, and the script only wants paths that start with `/notes/`. If the prefix later becomes a script argument, remember that the value shows up in request URLs and must not carry secrets or personally identifiable information.

**Authentication and headers.** The revised command signs the request with AWS SigV4. It passes the access key ID and secret through `--user` and the session token through `x-amz-security-token`:

```bash
curl "https://bedrock.$AWS_REGION.amazonaws.com/anthropic/v1/memory_stores/$MEMORY_STORE_ID/memories?path_prefix=/notes/" \
    -H 'anthropic-version: 2026-10-21' \
    -H 'anthropic-beta: managed-agents-2026-04-01' \
    --aws-sigv4 "aws:amz:$AWS_REGION:bedrock" \
    --user "$AWS_ACCESS_KEY_ID:$AWS_SECRET_ACCESS_KEY" \
    -H "x-amz-security-token: $AWS_SESSION_TOKEN"
```

The endpoint treats `anthropic-version` (a string) and `anthropic-beta` (an array of beta names) as optional headers. The values shown, `2026-10-21` and `managed-agents-2026-04-01`, are the ones in Anthropic's curl example for this endpoint, which uses the same host, the same `aws:amz:$AWS_REGION:bedrock` signing string and the same credential variables.